An internal plugin catalog that suddenly shows no display names, descriptions, release notes, manifest versions, or components for any plugin should not record those plugins as empty. In a Claude Enterprise organization that encrypts plugin data with its own key, the Plugins API sends `null` for `display_name`, `description`, `manifest_version`, `release_notes`, and `components` whenever that key cannot be used. A pattern this uniform may mean that the customer-managed encryption key is unavailable, even though the plugins did declare values.